**Q: We stream Claude responses and read metadata from the last event, but the thinking-drop report is never there. Where does it show up?**

Read the first event. When you stream from the Messages API with the beta header `thinking-binding-controls-2026-08-01`, the `input_transformations` array arrives on the `message` object in the `message_start` event. This array lists thinking blocks that were dropped or that failed the preserved-thinking check on models such as Claude Fable 5.2.

It appears again in the final `message_delta` in only one situation: after a server-side model fallback happens in the middle of the stream. Code that looks only at `message_delta` will therefore miss the report on ordinary streams. Capture it from `message_start`, and also check the final `message_delta` to cover the fallback case.